**Briefing: video and camera samples for the Zoom Video SDK on Windows**

Zoom's official Windows samples, as catalogued in the Zoom plugin's Video SDK Windows skill, handle video in three ways: reading frames, sending frames, and working with cameras and shares.

*Reading frames.* VSDK_getRawVideo captures raw YUV420 video, a format whose frame data is split into Y, U and V planes. The app implements `IZoomVideoSDKRawDataPipeDelegate` and overrides one callback, then subscribes to a user's video pipe at a given resolution:

```cpp
class VideoCapture : public IZoomVideoSDKRawDataPipeDelegate {
    void onRawDataFrameReceived(YUVRawDataI420* data) override {
        int width = data->GetStreamWidth();
        int height = data->GetStreamHeight();
        char* yBuffer = data->GetYBuffer();
        char* uBuffer = data->GetUBuffer();
        char* vBuffer = data->GetVBuffer();
        // Process frames...
    }
};

IZoomVideoSDKRawDataPipe* pipe = user->GetVideoPipe();
pipe->subscribe(ZoomVideoSDKResolution_720P, videoCapture);
```

The sample also shows how to handle resolution and rotation.

*Sending frames.* VSDK_sendRawVideo runs the other way and presents custom video as a virtual camera. It implements `IZoomVideoSDKVideoSource`, delivers frames through `sendVideoFrame()`, and demonstrates creating YUV frames and controlling the frame rate.

*Cameras and shares.* Five samples cover this ground. VSDK_MultiStreamVideo supports multiple video streams and multiple cameras. VSDK_PreviewCameraAndMicrophone tests devices before joining. Two samples use a second camera differently: VSDK_Share2ndCameraAsMultiCam shares it as a multi-camera source, while VSDK_Share2ndCameraAsShareScreenDemo sends camera content as a share. VSDK_ShareScreenPreprocessorDemo applies custom processing to a share.